**We finished setting up an EFS workspace yesterday. What has to change in our service config so that calls land in it?**

Change the credential or identifier that the service sends. On Claude Platform, the Developer API key or workspace ID sent with a request determines which workspace handles it. Enterprise Frontier Safeguards (EFS), which is in beta, applies per workspace, so a service comes under EFS when it sends the key or ID of a workspace where EFS has taken effect.

A service that keeps sending the key of an older, non-EFS workspace keeps using that older workspace, because creating the new one left existing workspaces and their Developer API keys as they were. Go through each service that is meant for EFS and confirm which key or workspace ID it sends.